**Self-Test: Who Can Get Enterprise Frontier Safeguards?**

Mark each statement about Anthropic's Enterprise Frontier Safeguards (EFS) true or false, then check the key. PHI means protected health information, BAA means Business Associate Agreement, and ZDR means zero data retention.

1. EFS has left beta.
2. Any approved company may pass EFS along to its own customers.
3. Turning on HIPAA readiness rules an organization out of EFS.
4. Signing a BAA with Anthropic opens EFS on Claude Platform to an organization that processes PHI.
5. A company with a BAA can currently use EFS on Amazon Bedrock.
6. A company with a BAA and Legacy ZDR should declare its existing organization free of PHI.

**Answer key**

1. **False.** EFS is in beta. It is provided under the customer's agreement with Anthropic, such as the Commercial Terms of Service, the Service Specific Terms and the Internal use only terms.
2. **False.** The default scope is the organization's internal use. Offering EFS to customers requires Anthropic's approval for that purpose.
3. **True.** An organization can't get EFS while HIPAA readiness is on.
4. **False.** On Claude Platform, accepting the terms grants EFS access solely to organizations that don't process PHI, and a BAA leaves that rule in place.
5. **False.** With a BAA, EFS is not currently available on Amazon Bedrock or on Claude Models on Google Cloud (Google managed).
6. **False.** That company should use EFS in a new organization. It must not confirm that the current one is free of PHI, whether in the Verification Portal (Anthropic's site for program applications) or through its account team.